**GCP credential types in Claude Tag**

**GCP access token (with Service Account Key)** and **GCP IAP (with Service Account Key)** are the two Google Cloud credential types for Claude Tag custom connectors. The access token type is for Google Cloud APIs: the proxy exchanges the service account key for an access token. If such a connector covers Cloud Storage, signed URLs and downloads of large Go modules can fail. The IAP type is for Google Cloud services behind Identity-Aware Proxy.